The `--debug` flag in the `ant` CLI, the command-line client for the Claude API, sends its output to standard error (stderr). That output is the HTTP request and response for the command, with headers and body. Because the trace travels on stderr, a shell redirect of that stream captures it in a file:

```bash
ant --debug beta:agents list 2> debug.log
```

After this runs, `debug.log` holds the HTTP trace for the agent listing.